**Q: How does the cold-start interview in Anthropic's regulatory-legal plugin (claude-for-legal) work out what "material" means for me?**

It walks through eight examples and asks, for each, whether you would want to know immediately, in a weekly digest, or not at all:

1. A final rule from one of your regulators
2. A proposed rule (NPRM) with its comment period open
3. An enforcement action against a company in your sector
4. An enforcement action against a company outside your sector, for something you do
5. A commissioner's speech signaling priorities
6. A blog post from the agency
7. A settlement with no admission of wrongdoing
8. New guidance that is sub-regulatory and not binding

Your answers build the materiality threshold that `/regulatory-legal:cold-start-interview` writes into your practice profile.